**Filtering `input_transformations` in a test assertion**

`input_transformations`, returned by the Claude API under the beta header `thinking-binding-controls-2026-08-01`, can be non-empty even when your code changed nothing. After a model switch, entries with `model_binding_mismatch` or `organization_binding_mismatch` are expected, so a test demanding an empty array fails then too. Fail only on the reason `prefix_binding_mismatch`, which means content before a thinking block changed. In Python, for a `response` from a session that sends `"drop_block"`:

```python
entries = response.input_transformations or []
failures = [
    entry for entry in entries
    if entry.type == "thinking_dropped" and entry.reason == "prefix_binding_mismatch"
]
assert not failures
```